Redesigning a screen from patterns that real apps ship, while staying in the user's own design system, is the job of a skill for AI agents in the Claude marketplace. Its listing says the skill supplies "the references behind every change" it makes. This skill is part of the Mobbin plugin, which also includes the Mobbin MCP (MCP is short for Model Context Protocol).